**Q: I'm a registered patent agent, and a trademark cease-and-desist landed on my desk. My privilege should cover the triage memo from the ip-legal plugin, shouldn't it?**

According to the plugin's cease-desist skill, in Anthropic's claude-for-legal repository, it does not. For a registered patent agent working on a non-patent matter, the skill marks the memo "CONFIDENTIAL — NOT PRIVILEGED." That category includes trademark, copyright, open source, trade secret, contract and anything else outside USPTO practice. The stated reason is that a patent agent's privilege is limited to patent prosecution before the USPTO (*In re Queen's University at Kingston*, 820 F.3d 1287 (Fed. Cir. 2016)). The marking tells you to treat the memo as confidential, bring it to counsel, let counsel mark it, and not forward it as a privileged document.